Can a developer expect existing C# code for the Claude API to keep working after updating the client package? That is the goal: upgrades are meant to go smoothly enough to be relied on. A caveat applies, since some incompatible changes can appear under a minor version number, namely ones touching undocumented internals or ones unlikely to affect most users. The goal and its caveat together describe how the Anthropic C# SDK, the `Anthropic` package on NuGet, handles backward compatibility.